A vanilla JavaScript page that runs inside the Zoom client can get Zoom's APIs from a CDN script:

```html
<script src="https://appssdk.zoom.us/sdk.js"></script>
```

A project built on a framework is pointed to npm instead, where the package is installed with `npm install @zoom/appssdk` and brought in with `import zoomSdk from '@zoom/appssdk'`. The npm-for-frameworks recommendation comes from the Zoom plugin's `zoom-apps-sdk` skill, and either route loads the Zoom Apps SDK.